**I saved the EFS settings on my workspace. Am I finished, or is there another step?**

One part remains. Setting up Enterprise Frontier Safeguards (EFS, in beta) on Claude Models on Google Cloud (Anthropic managed) has three parts: add cloud resources, turn on EFS for a workspace, and check your setup. That final check comes before any real traffic, and it has three pieces:

1. Send test requests to the EFS workspace.
2. Confirm that objects arrive in your Google Cloud Storage bucket.
3. Open the Workspaces page in the Claude Console, select the workspace, and check that **Cases, transcripts** under **Data retention** shows your bucket.

Your production traffic stays on your existing workspaces during the waiting period that follows the first new object.